**When `sshHostSandboxUnavailable` applies**

`sshHostSandboxUnavailable`, the Claude Desktop on 3P key that chooses between `warn` and `refuse` when the sandbox cannot start on an SSH host, applies in an administrator's configuration with one exception. The exception requires both that `allowedEgressHosts` holds `*` and that `allowedWorkspaceFolders` is unset. A value that the app cannot read counts as `refuse`, which stops the affected new SSH sessions. Where a bootstrap server or the Admin Console delivers configuration, set the key there rather than in MDM.